**`check_triggered` for Claude Code**

`check_triggered` is the bash function in an Agent Skills trigger eval script that reports whether a skill was invoked for a query. It should return 0 when the skill was invoked and 1 otherwise. The Claude Code version runs the query with JSON output and uses `jq` to look for a `Skill` tool call whose input names the skill held in `SKILL_NAME`. With any other agent client, replace the function with detection logic suited to that client.

```bash
check_triggered() {
  local query="$1"
  claude -p "$query" --output-format json 2>/dev/null \
 | jq -e --arg skill "$SKILL_NAME" \
      'any(.messages[].content[]; .type == "tool_use" and .name == "Skill" and .input.skill == $skill)' \
      > /dev/null 2>&1
}
```